**The Apps section of the Compliance API**

Apps is the part of Anthropic's Compliance API whose endpoints share one path prefix:

```
/v1/compliance/apps
```

Under that prefix sit endpoints for chats, files referenced in chat messages, Claude-generated files, projects, project documents, artifacts, local sessions, remote sessions, and Code Artifacts. Operations use `GET` to list, read or download a resource, and `DELETE` where a resource such as a chat, chat file, project or project document can be removed.